Finding a matter on disk in the litigation-legal plugin means looking in a `matters/` folder: an open matter has a subfolder named by its slug, and a closed one is kept in `matters/_archived/`, still readable though no longer active. Next to `matters/` is the practice-level profile, `CLAUDE.md`. For this plugin from Anthropic's claude-for-legal repository, both live under one root:

```
~/.claude/plugins/config/claude-for-legal/litigation-legal/
```